Searches that stay on the user's own machine are the privacy claim made for one Claude marketplace plugin about Ableton products. According to its listing, every search runs locally, and the tool adds no network requests or API calls of its own to whatever Claude itself makes. The plugin in question is Ableton Knowledge, a prototype made by Ableton.